Skills in Claude Code, which are markdown files of instructions, knowledge, or workflows, are a good match for reusable content, reference docs, and repeatable tasks. One example is a `/deploy` skill that runs your deployment checklist; another is an API docs skill containing endpoint patterns. Two triggers point to creating one. A prompt you keep typing to start a task should be saved as a user-invocable skill, and a playbook pasted into chat for the third time should be captured as a skill.